After a Claude API call returns in PHP, the answer reaches the terminal through a short loop that echoes text blocks, ends each with a line break, and passes over any other block:

```php
foreach ($message->content as $block) {
    if ($block instanceof TextBlock) {
        echo $block->text . PHP_EOL;
    }
}
```

The short name `TextBlock` in that test comes from `use Anthropic\Messages\TextBlock;`. The Anthropic PHP SDK quickstart lists it beside `use Anthropic\Client;` and `use Anthropic\Messages\Model;`, all placed below `require 'vendor/autoload.php';`.